**A new EFS workspace in a Legacy ZDR organization**

Even in an organization with Legacy Zero Data Retention (ZDR), a workspace created with your Google Cloud Storage bucket attached runs on Enterprise Frontier Safeguards (EFS, beta). Put the privacy settings used for attaching into the Claude Admin API's Create Workspace request. They are named `inference_data_privacy`, or `inferenceDataPrivacy` in the Java and PHP SDKs and `InferenceDataPrivacy` in C# and Go. The Python form is:

```python
inference_data_privacy={
    "safeguards_storage": {
        "type": "external",
        "external_storage_id": "estrg_01SDCCSbTxrXDpWc1phhtcfK",
    },
    "human_review": {"type": "disabled"},
},
```

One response rules out a resend because the workspace already exists: `workspace_created_incomplete`.